# Troubleshooting: a Claude Code teammate returns without its role

**Applies to:** in-process teammates (those opened from the agent panel) in Claude Code agent teams, an experimental feature turned on by `CLAUDE_CODE_EXPERIMENTAL_AGENT_TEAMS=1`.

**Symptom.** A teammate was spawned from a subagent definition and stopped running. Claude later messaged it, and it now lacks the definition's tools and instructions.

**What happened.** Messaging an in-process teammate that is no longer running makes Claude Code bring it back within the same session. The teammate receives any conversation saved for it, and the message becomes its next prompt. A definition stored in a project's `.claude/agents/` directory or in an `--add-dir` directory is re-applied at that point only if you have trusted the folder that holds the agent file. Without that trust, the teammate returns with nothing from the definition and keeps only the tools that Claude Code gives every in-process teammate.

**Fix.** Trust the folder the agent file is in. Having trusted a parent folder isn't enough.

**What a correct tool set looks like.** With the definition applied, the teammate has:

- the tools in the definition's `tools` list;
- Read, Write, and Edit, if the definition has persistent memory enabled;
- `SendMessage`;
- `TaskCreate`, `TaskGet`, `TaskList`, and `TaskUpdate`, if the session has the Task tools.

Tools named in `disallowedTools` are taken out of an in-process teammate's set.

**Not a fault.** If `SendMessage` or one of the added Task tools appears in `disallowedTools` and the teammate can still use it, the definition hasn't been lost. Those additions remain available even when the list names them.